**I assumed `"error"` mode would reject any switch to or from Claude Haiku 5.5 that loses reasoning. Is that right?**

No. On the Claude API, `prefix_mismatch_behavior` governs history edits, not model switches. When the new model can't read a `thinking` block, the block is dropped with reason `model_binding_mismatch` and the request returns 200 in both `"error"` and `"drop_block"` modes.

Drops happen when you move onto Claude Haiku 5.5 from an Opus 5-series model, Claude Sonnet 5.5, or a Fable or Mythos model, and when you move from Haiku 5.5 to a model that doesn't read its blocks. Reasoning is kept going from Claude Haiku 4.5 to Haiku 5.5, and from Haiku 5.5 up to Claude Opus 5.5, Claude Sonnet 5.5, Claude Fable 5.2 or Claude Mythos 5.2.